Catching up on what changed, tracing a claim or decision back to its source, and recovering commitments are tasks that one Claude marketplace listing offers to users with Grain meeting recordings. The same listing adds preparing for meetings, spotting patterns across conversations, and drafting briefs, updates and emails that are backed by evidence. All of these uses are claimed for the plugin called Meeting Memory by Grain.